# Handler or future? Comparing two endings for an async Claude stream in Java

A bare `subscribe(chunk -> ...)` lambda in the Anthropic Java SDK sees only chunks, the pieces of a streamed response. Reacting to the end of the stream, or to a failure, takes one of two further tools.

| | `AsyncStreamResponse.Handler` | `onCompleteFuture()` |
| --- | --- | --- |
| How it attaches | Passed to `subscribe()` as `new AsyncStreamResponse.Handler<>()` | Chained after `subscribe(chunk -> ...)` |
| Chunks go to | `onNext(RawMessageStreamEvent chunk)` | The lambda |
| The ending goes to | `onComplete(Optional<Throwable> error)` | `whenComplete((unused, error) -> ...)` |
| Failure looks like | A present `Optional` | A non-null `error` |
| Normal end looks like | An empty `Optional` | A null `error` |

The two failure checks differ: `error.isPresent()` for the handler, `error != null` for the future.

Pick the handler when chunk logic and ending logic belong in one object. Pick the future when the code needs to chain work or wait. Waiting matters with `MessageAccumulator`, the helper that turns streamed events into a `Message`. It is called within `subscribe()`, and the code joins the future before reading the result:

```java
MessageAccumulator messageAccumulator = MessageAccumulator.create();

client.async().messages()
    .createStreaming(params)
    .subscribe(event -> messageAccumulator.accumulate(event))
    .onCompleteFuture()
    .join();

Message message = messageAccumulator.message();
```

Threading is a separate choice. Unless told otherwise, each client streams on its own cached thread pool `Executor`, which leaves the calling thread free. One stream can be sent to another executor through the second parameter of `subscribe()`:

```java
client.async().messages().createStreaming(params).subscribe(
    chunk -> IO.println(chunk), Executors.newFixedThreadPool(4)
);
```

In both snippets, `client` is an `AnthropicClient` and `params` is a `MessageCreateParams`.